### Where to look when Claude Code requests don't get through

Your local network, your proxy, your firewall, and a cloud environment's network policy are the usual sources of trouble when a Claude Code request never arrives at its destination. The same places are the likely origin when a response gets changed in transit by something between the API and Claude Code. These two patterns account for most of what Claude Code groups as network and connection errors, although a local cause like a failed archive write also applies to some entries in that group.